**Slack's own identifiers for a channel under another workspace**

`T0123ABCD` and `C0456EFGH` show the form of Slack's own identifiers: a workspace begins with `T`, and a channel begins with `C` or `G`. For a channel under another workspace, the public beta Anthropic Terraform provider reports them as `workspace_id` and `channel_id` in a read-only `slack` object. In the `anthropic_beta_claude_tag_slack_channels` data source, that object sits in the `slack_grid_channel` settings level under `items.sources.reply_mode` and `items.sources.model`.

```text
items.sources.reply_mode.slack_grid_channel.slack.workspace_id
items.sources.reply_mode.slack_grid_channel.slack.channel_id
items.sources.model.slack_grid_channel.slack.workspace_id
items.sources.model.slack_grid_channel.slack.channel_id
```